Fewer interruptions with safety checks still running in the background is the combination a user gets from "Automatically approve" (Auto) in Claude in Chrome. Each action is reviewed for risks such as data exfiltration or prompt injection, and whatever Claude judges unsafe is blocked without the user having to step in. Compared with "Manually approve," fewer prompts appear, since Claude does not ask about every step. No defense is perfect, so the mode doesn't replace the user's judgment.